To make Terraform use one particular set of named AWS credentials for Claude Managed Agents on Amazon Bedrock, give the profile's name to `aws_profile` in the Anthropic provider block. Don't confuse it with `profile`, one of five arguments that a `platform = "bedrock"` block can't contain. The remaining four are `api_key`, `auth_token`, `base_url` and `organization_id`.

```hcl
provider "anthropic" {
  platform       = "bedrock"
  aws_profile    = "deploy"
  aws_account_id = "123456789012"
  aws_region     = "us-east-1"
  workspace_id   = "default"
}
```